**A defect with no rule to cite**

An incoming-goods inspector has found a problem with a part, but nobody can locate the document that states what the part should meet. He wants to know whether the entry will drop out of sight until someone finds it.

It stays visible. In the claude-for-manufacturing plugin's quality register record contract, a row takes the `status` value `blocked` when there is no locatable requirement, and its `requirement_cited` field is then null. The Quality Register page, the dashboard rebuilt from every row, lists a `blocked` row with the open items. The row carries the pill *blocked* and the reason "no locatable requirement".

The inspector should look among the open items for that pill, and the stated reason tells his colleagues what is holding the entry up.